**Q: First time using Claude Code. I want a dark mode toggle in my app, but I'd like to see the approach before any code changes. What are the steps?**

Use Plan Mode, where Claude analyzes your codebase and returns a plan without editing source files. Open your project's root directory and run `claude`. Press Shift + Tab until the status bar shows plan mode on. Then write a descriptive prompt:

```
My app needs a dark mode implemented across the entire app. Can you create a toggle switch on the header that allows a user to toggle between light mode and dark mode? I need you to find a good contrast color that works based on my existing light theme.
```

Let Claude plan it out, then review the plan and accept it if it looks good.